Monthly pooled budget is the Claude Enterprise field that sets the one amount a group's members share each month. To reach it, go to Organization settings > Usage > Spend limits > By group/tier, open the group's menu, and select "Edit limit." A Member monthly limit is optional. For a group with no spend limit yet, click the add button on the same tab and set the pooled budget while adding the group. Pools aren't available through the Admin API yet.